**`status` equivalents for plain and error results**

Two values of the `status` field in a Claude API `tool_result` block have equivalents that don't use the field. `status: "completed"` matches a block that has neither `status` nor `is_error`. `status: "failed"` matches `is_error: true`. The two fields can't share a block under any combination of values, so even a pairing that agrees, such as `status: "failed"` with `is_error: true`, isn't allowed. An application picks one field or omits both.